**Where the Excel Agent's instructions and dependencies are written**

Someone exploring the Excel demo agent in the anthropics/claude-agent-sdk-demos repository may want to know what the agent is told to do and which Python packages it depends on. Each answer has its own file in the `excel-demo/agent` folder. The list of Python dependencies is in `requirements.txt`, while the instructions for the Excel Agent are in `CLAUDE.MD`.